**Reply to a team lead: what your developers will notice under CMEK on Claude Platform**

You asked what changes day to day once your organization adopts customer-managed encryption keys (CMEK) and encrypts Claude Platform data with its own key.

Start with the workspace, because not every one qualifies. A key can be attached only where the workspace has **Standard data retention** (30 days) or uses Enterprise Frontier Safeguards (beta). That is the point to check if you have been working with zero data retention (ZDR).

The most visible change is in the Claude Console. In a workspace that uses your key, the Playground loses **History** and **Share**, and the browser no longer saves new prompts and responses. The **Feedback** option stays, and no setting removes it. Ratings and comments that members choose to send through it are encrypted with Anthropic's key, so tell people that before they paste text into a comment.

Two kinds of data about people also remain under Anthropic's key. One is account data for users in your organization, which includes names, email addresses, and profile pictures. The other is user profiles: fields such as `name` and `metadata` aren't encrypted with your key, and developers shouldn't store sensitive personal data in profile `metadata`.

You mentioned that some developers route Claude Code through an LLM gateway with a custom `ANTHROPIC_BASE_URL`. With a gateway or proxy like that, CMEK does not apply to Claude Code's operational telemetry. Setting the `DISABLE_TELEMETRY` environment variable to `1` turns the telemetry off.